A figure in a trial forecast report never stands alone: it comes with its conditions, its unit and its timepoint. Attributing it to "project knowledge" is ruled out as laundering, and the original primary citation has to follow the figure wherever it is reused. Claude works under these rules when writing reports for Clinical Trial Forecast, the skill in Anthropic's anthropics/life-sciences repository, whose style guide states them under "Evidence and calibration".